`attachments` on a trace turn is where the claude-api skill's eval format records output artifacts. A trace is the per-case transcript that the runner writes to `traces/<id>_rep<k>.json`, and an artifact belongs on the specific turn that produced it. The file itself is written under the variant directory (`baseline` or `v<N>`), with `ref` giving its path relative to the flow root.

```json
{"role":"assistant","content":"...","attachments":[{"kind":"html","ref":"baseline/out/case_3.html"}]}
```